**Why does my prefill on Claude Opus 4.5 fail when it looks like valid text?**

*I end `messages` with `{"role": "assistant", "content": "The answer is "}` and the Claude API gives me a 400. The model is `claude-opus-4-5-20251101`.*

Look at the last character: it's a space. A prefill is an `assistant` message placed last in `messages`, which Claude continues. Claude 4.5 and earlier models accept one unless the model is retired on your platform, but the Messages API returns a 400 error when the prefill ends with whitespace. Finish on a visible character instead:

```python
{"role": "assistant", "content": "The answer is ("}
```

Trimming helps only on Claude 4.5 and earlier models. All other models return a 400 error for any prefill.